**The `attribute.org` principal set for Claude Tag**

The `attribute.org` principal set stands for all of one organization's Claude Tag agents (an agent is Claude's identity in one Slack channel), so a single Google Cloud IAM grant reaches them together. It depends on an attribute mapping on the workload identity provider: `attribute.org` = `assertion.tenant`, where the token's `tenant` claim carries the organization ID. Replace `123456789` with your project number, `claude` with your pool ID, and the placeholder with your organization ID:

```text
principalSet://iam.googleapis.com/projects/123456789/locations/global/workloadIdentityPools/claude/attribute.org/<your organization ID>
```